**Q: Ours is called `tunnel-east`. I swapped that name into the first Claude Enterprise MCP tunnel repair step, then followed a link to another page. Do I go back to `mcp-tunnel` there?**

Keep using `tunnel-east`. An install with another install name uses that name in place of `mcp-tunnel` in each step and command, and the rule carries over to linked pages. The Helm history check, for instance, becomes:

```bash
helm history tunnel-east -n tunnel-east
```

Two other defaults hold unless a step says otherwise. Helm commands use `values.yaml`, and Docker Compose commands run in the install's deployment directory. On a research preview tunnel, these repair instructions apply only from release 3.0.0 onward.